**Streaming a strict `tool_use` block**

The `tool_use` block carries a tool call's `name` and `input` in a Claude API response. When you stream a call to a strict tool, meaning one defined with `strict: true` so that its inputs follow its JSON Schema, the block starts once its first input is ready. The input can be delivered all at once when the call ends, or one parameter at a time. Write client code that handles both patterns.